"AI Fluency for Scientists," a beta course on Claude Academy, is written for working scientists in the life sciences. Its audience covers three kinds of work: bench, computational and clinical. The course requires no AI experience, so a researcher who has never worked with Claude or another AI tool can begin with the first lesson.